After a connector search, a hospital scheduling coordinator customizing a plugin is looking at a list of matches. She wants to know what each one tells her and which parts matter for the next step.

In the cowork-plugin-customizer skill from Anthropic's anthropics/knowledge-work-plugins repository, `search_mcp_registry` is the tool that searches the MCP directory for connectors, and every result it returns has six fields:

- `name`: the MCP display name
- `description`: a one-liner description
- `tools`: the list of tool names the MCP provides
- `url`: the MCP endpoint URL, to be used in `.mcp.json`
- `directoryUuid`: the UUID for use with `suggest_connectors`, the tool that shows Connect buttons
- `connected`: a boolean saying whether the user has this MCP connected

She can pick a match from the first three fields. `connected` shows whether she already has it, while `directoryUuid` and `url` feed the connection and config steps.